Inspecting code, editing it, running the tests and going around again requires one tool for files and another for commands. In the Claude API, file reading and modification come from type `text_editor_20250728`, whose name is `str_replace_based_edit_tool`. Tests and builds run through type `bash_20250124`, whose name is `bash`.

```json
{
  "tools": [
    { "type": "text_editor_20250728", "name": "str_replace_based_edit_tool" },
    { "type": "bash_20250124", "name": "bash" }
  ]
}
```

Declaring both entries in `tools` gives the coding agent pattern.